Lost data, or data rendered inaccurate, is among the harms for which a GPLv3 copyright holder is not liable, and the same holds for anyone who modifies or conveys the program as permitted. General, special, incidental and consequential damages from using or being unable to use the program are all excluded, even after a warning that they might occur. The exceptions are liability required by applicable law or agreed to in writing. This is section 16, Limitation of Liability, of the GNU General Public License version 3, printed in the anthropics/skills third-party notices.